Runtime pricing in Claude Managed Agents rests on a time measurement that ignores double counting. Suppose three threads of one session are all busy during the same minute. That minute adds 60 seconds to the session's measurement, not 180, since overlap among concurrent threads is tallied once. The value is published in the session's cumulative usage snapshot, the `session.usage` event, under the field name `active_seconds`.